Running agent sessions on a timetable without maintaining a scheduler of one's own became possible in Claude Managed Agents on June 9, 2026. The timing is expressed as a cron schedule, and sessions run according to it. A team that wants an agent to review new support tickets every hour, for instance, can use this feature, which is called scheduled deployments.